A sneaker brand's social media coordinator has four small jobs on his list. He needs a presenter holding a shoe with every stitch correct, the same presenter without glasses, a clean catalog shot, and a picture in the brand's style.

According to the QuickDesign skill, part of the `quickdesign` plugin in anthropics/claude-plugins-community, Nano Banana 2 suits all four. For an avatar, meaning the on-camera person, holding or wearing a product with pixel-faithful detail, the skill recommends a multi-reference edit with three images: the avatar, the product from the side and the product from the top. Removing the glasses counts as a state change, as does emptying a mouth that was full in the original photo, and angle changes belong to the same group. The skill also lists products on a white background, lifestyle composites and brand-kit-styled images as uses for Nano Banana 2.